**A search that comes up empty**

Web search does not guarantee a dose. If Claude Fable 5.2 or Claude Opus 5.6 looks for a children's product label and fails to find it, the model withholds any number from memory and names the label's dosing chart, a pharmacist or the child's doctor. A successful search has a second stage: checking the label against an official copy, DailyMed being one example. For Claude Opus 5.6, the lookup covers only medicine that wasn't prescribed. Each model acts this way when its medication dosing block from Anthropic is in the system prompt.